**How to mine Gong and Granola for brand voice**

These steps follow the search guidance in the discover-brand skill of Tribe AI's Brand Voice plugin for Claude Cowork. Gong holds sales call transcripts, which show how a brand communicates in practice, and Granola holds meeting notes and transcripts.

1. **Select the calls.** Search Gong for calls tagged "won" or "closed-won", since these mark successful brand application. Add calls tagged "demo", "discovery" or "closing". Filter by top performers, whose language patterns define the implicit brand voice.
2. **Keep the focus on success.** Successful calls represent brand voice that works, so give them priority.
3. **Search the transcripts.** Look for value propositions specific to the company and for phrases that recur across successful calls. Find the calls in which competitors come up, because those discussions reveal positioning.
4. **Compare speakers.** Set the language of top performers beside the language of average performers.
5. **Study the fixed points of a call.** Watch for consistent opening lines and closing patterns. Note how objections are handled, as that language reveals brand positioning under pressure.
6. **Turn to Granola.** Query for meetings related to "brand", "positioning" and "messaging". List recent meetings and filter for customer-facing calls, then search for strategy sessions and brand planning meetings.
7. **Follow the people and the calendar.** Find meetings with key stakeholders such as marketing leads and executives, along with recurring series such as weekly brand syncs.
8. **Cross-reference.** When both platforms are available, check the Granola meeting notes against the Gong call transcripts.